A strict schema validator guards the sync job at a cookbook publisher, and it now rejects records for the house-style folders uploaded to Claude. It reports one field with the wrong type and another one missing. The failures began when the job stopped sending the `skills-2025-10-02` header.

Both changes are part of the current Skills API object shapes. With the beta header, `source` is a string, either `"custom"` or `"anthropic"`. Without it, `source` is an object such as `{"type": "custom"}`, so code reads `source.type`; the example catalog value is `"anthropic_example"`.

The missing field is `directory` on version objects. It exists only in the beta shape, where it always equaled the Skill's `name`. The schema should drop it, and anything that used it can read the Skill `name`.